While building a spending dashboard for a property management company on Claude Enterprise, a developer finds blank-looking rows in the monthly numbers and suspects a bug.

Those rows are expected in the Usage and Cost Analytics API's beta reports by project and project tag, a tag being a key and value set on a claude.ai project. Grouped by both, a report has one row for each project and value combination with usage or cost, and `null` marks usage with no project or no value. Here names stand in for project IDs:

| Project | `cost_code` | Cost (USD) |
| --- | --- | --- |
| Market analysis | `CC-4410` | $864 |
| `null` | `null` | $500 |
| Contract review | `CC-4410` | $300 |
| Office move | `null` | $150 |

Grouped by only `cost_code`, there is one row per value: $1,164 USD for `CC-4410`, and $650 USD in a single `null` row that combines the usage without a value.